**How to move an MCP credential to a new server address in Claude Managed Agents, and back again**

Suppose a team relocates its MCP server, then later returns to the original address. In Claude Managed Agents, an MCP credential is stored in a vault (one end user's set of credentials) and keyed by `mcp_server_url`. That field is locked after creation, so an update call cannot change it.

1. **Opt in to the beta.** Vaults are in beta on every model, and requests need the beta header `managed-agents-2026-04-01`. Beta headers are the mechanism that gives a developer access to experimental features and new model capabilities before they join the standard API.

2. **Archive the outdated credential.** Send this request, filling in both IDs:

```
POST /v1/vaults/{id}/credentials/{cred_id}/archive
```

   The call targets that single credential and purges its secret payload. Have the token for the new credential ready from your own authorization flow, since the archived one no longer holds a secret.

3. **Create a credential for the new address** in the same vault. When the agent connects to a server at that URL during a session, the token is injected automatically. Until a matching credential exists, the connection is attempted unauthenticated and errors if the server requires authentication.

4. **Return to the old address when needed.** The archived record still displays its original `mcp_server_url`, yet it does not hold on to that key. Archiving freed the key, so a replacement credential can be created for the same URL.

Credentials keyed by `secret_name` behave the same way: the name stays visible on the archived record and becomes available for a replacement.